One release or two? The developer of a marina's berth-booking assistant on Claude Haiku 4.5 must change the model to Claude Sonnet 5.6 and also revise the system prompt and tool definitions, while boat owners have chats in progress.

A single release works. Coming from Claude Sonnet 5, Sonnet 4.6, Sonnet 4.5, Sonnet 4 or Haiku 4.5, system prompt and tool changes can be made together with the model switch.

One exception involves the prefix check, which verifies that nothing before a returned thinking block has changed. If a conversation already holds blocks from a model with preserved thinking, the failing blocks must also be dropped. Send the `thinking-binding-controls-2026-08-01` beta header and this setting until that conversation ends, treating it as a stopgap since dropping blocks can raise output tokens:

```json
"thinking": {
  "type": "adaptive",
  "block_binding": { "prefix_mismatch_behavior": "drop_block" }
}
```